**Work breakdown: a new workspace and its tracing on Claude Platform**

A search team is getting its own Claude Platform workspace and wants OpenTelemetry traces from its first day. Claude Platform has two kinds of tracing with separate setups, so the plan splits into three tasks for two people.

| Task | Owner | What it involves |
| --- | --- | --- |
| Create the workspace and add its members | Administrator | Workspace operations through the API |
| Set up API tracing | Administrator | Adding a destination through the Admin API or the Console |
| Set up SDK tracing | Application developer | An install command for the team's language, plus a tracer provider |

For the first task, the administrator works from `https://platform.claude.com/docs/en/manage-claude/workspaces.md`. That page covers creating, listing and archiving workspaces by API, and managing their members. Create and member management are needed now. List confirms the result, and archive is noted for the day the project ends.

The second task follows the first, because API tracing includes workspace selection and the administrator wants the new workspace in place beforehand. Selection is documented at `https://platform.claude.com/docs/en/manage-claude/opentelemetry/api.md`, where the administrator also finds how `traceparent` propagation works, which delivery rules and limits apply, and which delivery errors can occur.

The third task happens in the application's own code and configuration. The developer opens `https://platform.claude.com/docs/en/manage-claude/opentelemetry/sdk.md`, takes the install command for the language in use, and follows the tracer provider setup. The SDK options and environment variables on that page go into the service's deployment configuration.

If the team later decides on one kind of tracing only, the row for the other kind is dropped from the table.